**Q: Claude says it made my spreadsheet, but there's nothing in my project folder. Where did it go?**

It is not on your machine yet. When you use a Claude Skill such as `xlsx` (the Anthropic-managed Excel skill, in beta on the Claude API), the file is created in Claude's code execution environment. Two more steps bring it to your disk, as the Claude Cookbook tutorial "Introduction to Claude Skills" (October 14, 2025) explains. First, your application extracts the `file_id`, the identifier of the created file, from the response. Second, it downloads the file with the Files API. The tutorial's Python SDK request to `client.beta.messages.create()` lists `files-api-2025-04-14` in `betas`, which is required for downloading files, alongside `code-execution-2025-08-25` and `skills-2025-10-02`.